A startup sells a recipe-planning app to restaurants, and those restaurants reach Claude through the app, which runs on Claude in Microsoft Foundry. An engineer has the Azure subscription ID copied and is about to enter it in Anthropic's Verification Portal to tie the subscription to the company's Anthropic organization.

He should stop there. When a company's own customers use Claude through its product on Claude in Microsoft Foundry, the company does not link the Azure subscription itself. The self-service steps in the Verification Portal are the wrong route for that case. Instead, the company's Anthropic account team does the linking, and what they link is the Foundry organization.

His next move is to contact the account team and send them what they need for the Foundry link. Since a customer can't unlink a cloud account alone, skipping the portal also avoids a link he couldn't reverse.